A subtitle-editing tool has an agent that names `claude-opus-5-6`. Its developer keeps three copies of the definition in folders labeled AWS, Google, and Azure, assuming that every cloud needs its own spelling of the model name.

One copy is enough on a self-hosted Claude Managed Agents server. Agents refer to models by Claude API ID, and the server converts that ID for whichever provider `inference.provider` selects. The definition that says `claude-opus-5-6` therefore runs without edits on Amazon Bedrock, Claude Models on Google Cloud (Google managed), or Microsoft Foundry.

Two conditions apply. The provider has to serve the model that the agent names. And when the model is more recent than the server's release, you might have to add it to the server's settings before agents can use it.